**Is there any point writing `autoAllowBashIfSandboxed` into our Claude Code policy, or can I leave the default alone?**

Set it explicitly in managed settings, the Claude Code settings that your platform team deploys. There are two reasons: the default differs between Claude Code versions, and a repository's settings could change the value if the managed file leaves it out.

```json
{
  "sandbox": {
    "enabled": true,
    "autoAllowBashIfSandboxed": false
  }
}
```

With `sandbox.autoAllowBashIfSandboxed` at `false`, commands that run in the sandbox go through the regular permission flow. Your allow rules and the current permission mode then determine whether Claude Code asks before running a command. For example, an entry such as `"Bash(make test)"` in `permissions.allow` lets that command run without a prompt.